**Speaking a prompt to Claude Code**

To speak to Claude Code instead of typing, first enable voice dictation, because the shortcut depends on it. After that you have two ways to control recording. One is to keep a key pressed while you talk. The other is tap-to-toggle, where a tap switches recording, and you select it by running `/voice tap`. The key for both styles is `Space`, and it can be rebound.